**`system-prompts/claude-opus-5-5`: a readable copy of the app prompt**

The path `release-notes/system-prompts/claude-opus-5-5` on Claude Platform leads to the system prompt that Claude Opus 5.5 uses on claude.ai and in the Claude apps. Written out in full, the address is https://platform.claude.com/docs/en/release-notes/system-prompts/claude-opus-5-5. Developers can open it to see how this model version is prompted in those two places. The stated scope is claude.ai and the Claude apps, and the last path segment matches the model's Claude API ID, `claude-opus-5-5`.